`workspace_user` is the role that every service account on Claude Platform already holds, implicitly, in the default workspace. The membership exists without the account being added explicitly. Calling the Claude API endpoint `POST /v1/organizations/workspaces/{workspace_id}/service_accounts` with the default workspace's ID adds the service account explicitly and assigns it the role chosen in the `workspace_role` body parameter.